**Claude declined to remember something about my health, and I'm tired of re-explaining it every time. Is there a way to let it?**

There is. Claude's memory leaves out sensitive subjects by default, including health, race, ethnicity, religious beliefs, politics, gender identity and similar areas. You can opt in by turning on Include sensitive topics in memory in Settings > Your Claude, or in Settings > Memory if you have the older Settings layout.

The same option is offered in a one-time notice, which appears in chat the first time Claude declines to save a memory because it touched a sensitive topic. Saving applies only from the moment you opt in. A few categories, such as financial account numbers, stay excluded regardless.